**Geography-scoped model API keys in MongoDB Atlas**

A geography-scoped key is the one kind of Atlas model API key that does not go to `ai.mongodb.com`. It uses the endpoint of the geography that it is scoped to. All other model API keys from MongoDB Atlas work with the `ai.mongodb.com` host. These keys give access to Voyage AI models through the Atlas Embedding and Reranking API, which Claude Platform developers can call for text embeddings, since Anthropic offers no embedding model of its own.